`/world-map` is one of the five commands in RPG Maker Helper by oasis-b, a read-only plugin from the Claude marketplace for RPG Maker MV and MZ projects. The command draws every RPG Maker map, together with how the maps connect, as a diagram.

```
/world-map
```